Yusuf's support tool prints only "request failed: 400" or "request failed: 404" when it cannot load a team's Claude Code configuration. The help desk cannot tell one failure from another, so every case lands on his desk.

Get RBAC Group Claude Code Managed Settings (`GET /v1/organizations/claude_code/managed_settings/rbac_groups/{rbac_group_id}`) puts a more specific code in `error.details.error_code` of the response body. Besides the general HTTP errors, the endpoint can return:

- `cmek_feature_unsupported` with HTTP status 400
- `cmek_key_disabled` with HTTP status 400
- `rbac_group_managed_settings_not_found` with HTTP status 404

Two codes share status 400, so Yusuf should log `error.details.error_code` along with the status. A `404` has other causes too: it is returned when the header `anthropic-beta: ce-claude-code-managed-settings-2026-10-06` is missing, or when the organization is not enabled for this beta. The Claude Code Managed Settings API is available to Claude Enterprise organizations only.